**Q: Checking my notes: in Cowork, accessibility audits come under the Design plugin and postmortems under the Engineering plugin. Do I have that the right way round?**

Yes, that's the right way round. The Cowork Design plugin runs accessibility audits, and it also generates critique frameworks, drafts UX copy, and structures user research plans. The Cowork Engineering plugin helps draft postmortems, along with other day-to-day engineering workflows such as writing standup summaries, coordinating incident response, and building deploy checklists. Anthropic added both to Cowork's library of pre-built plugin templates on February 24, 2026, and said each template was designed with practitioners in the relevant field.